Marta runs the firewall at a logistics company. The platform team wants Claude Code tasks that developers start from claude.ai to execute on company servers, and she asks which inbound ports Anthropic needs.

The answer is none. The team is setting up a Claude Code self-hosted environment, a public beta on Team and Enterprise plans that is off by default. Its runner, the program on company hosts that executes sessions, makes only outbound connections, and so do its sessions. No inbound connectivity from Anthropic is required.

The runner polls `api.anthropic.com` for work and posts setup-progress and failure events there, all over outbound HTTPS. That polling doubles as the runner's heartbeat. Marta's job is therefore on the egress side: she allows outbound HTTPS to `api.anthropic.com`, along with the other egress the deployment needs, such as the git host.